An unreadable `.git/config`, for example one with restrictive permissions, can stop Claude Code from creating a worktree. Claude Code skips the repository's own filter drivers, which are shell commands defined in git config, and it reads that file to do so. Make the file readable and try again. The failure shows up as `Could not read the repository git config to neutralize filter drivers`.